**Q: What happens to a project subagent in Claude Code if its folder isn't trusted? I trusted the parent directory and run with `-p`, so I thought I was covered.**

Neither one covers it. Hooks in a project-level subagent's frontmatter follow a stricter rule than hooks in settings files: trusting a parent folder isn't enough, and a `-p` session doesn't count as trusted. You need to accept the workspace trust dialog for the folder that contains the agent file.

Until then, the subagent itself still runs. Claude Code skips its frontmatter hooks and logs an error to the debug log explaining how to trust the folder. A `PreToolUse` validation hook in that frontmatter therefore blocks nothing. Hooks from user-level subagents in `~/.claude/agents/` and from `--agents` definitions don't need the trust step.